Two SDKs in different languages can stay in step without a person re-implementing every change, if Claude Code ports each merged PR and opens a matching one; the event to use is `pull_request.closed`, filtered to merged PRs. Human reviewers can likewise focus on design when Claude Code handles mechanical checks from the team's checklist, leaving inline comments and a summary, starting from `pull_request.opened`. Each setup is a cloud scheduled task with a GitHub trigger, a feature in research preview.